Dataset size decides how much one common optimization is worth. On a small dataset the change makes minimal difference, while on a large one the gains are dramatic. The optimization in question is the move from an O(n²) algorithm, such as one built on nested loops, to an O(n) implementation. Anthropic makes this observation in "Optimize code performance quickly," an article from October 6, 2025.